The minimum SDK versions for user profiles on Claude Models on Google Cloud (Anthropic managed), the Google Cloud platform that Anthropic operates, differ by language. Python, Go and Ruby need 2.3.0, Java needs 3.3.0, PHP needs 1.3.0, TypeScript's `@anthropic-ai/google-cloud-sdk` needs 1.1.1, and C#'s `Anthropic.GoogleCloud` needs 1.0.1. Any release below these numbers fails on user profile calls. Moving to the latest client is the main fix. An application can instead send these calls to the organization-level base URL.